**Where do I limit which models my Claude Enterprise users get?**

Go to the model settings page in Admin settings. That page is where admins on Claude Enterprise plans configure model entitlements, the feature that controls which models users can access and which effort levels they can use. From there, the controls can be applied to specific roles or to the whole organization. Anthropic announced model entitlements in the Claude changelog on July 1, 2026, and described them as being in beta. The announcement covers admins on Enterprise plans, and it lists Enterprise as the account type for the feature.